The seccomp filter in Anthropic Sandbox Runtime (srt), used on Linux to stop sandboxed code from creating Unix domain sockets, blocks more than `socket(AF_UNIX, ...)`. It also blocks three io_uring syscalls: `io_uring_setup`, `io_uring_enter` and `io_uring_register`. They are included because on Linux 5.19+ the `IORING_OP_SOCKET` operation would otherwise bypass the rule placed on `socket()`.